**I can never remember the exact phrase someone used in a meeting. If I use the Bota plugin in Claude, do I have to type the precise words to find it?**

No. According to its Claude marketplace listing, the Bota plugin searches your whole recording history by meaning, not just exact words. The plugin links Claude to the recordings from your Bota device, and you ask ordinary questions about them, such as what was decided, who said what, or what came out of last week's meetings. The listing says Claude then answers with the recording the information came from, so you can see which meeting or call is behind the reply.